Reviewing proxy logs, a network administrator at a publishing house finds traffic from a developer's laptop to a host that isn't on the list she configured for Claude Desktop on third-party (3P). The developer explains that a small script posts a chat message whenever Claude finishes an edit in a Code session.

That script is a hook that runs a command, and the egress allowlist, `allowedEgressHosts`, doesn't limit it. The list restricts shell commands that run inside Claude Code's sandbox. Three kinds of programs run outside that sandbox in Code sessions: hooks that run a command, local (stdio) MCP servers, and Claude Code mods. Each of them can reach any host that the network allows, whatever the list holds.

Editing `allowedEgressHosts` therefore won't stop this traffic. She can limit which hooks, local MCP servers, and mods run, or restrict the host in the company network.